**Troubleshooting guide: two OAuth errors with the Zoom Team Chat API**

The Team Chat OAuth setup example in the partner-built Zoom plugin for Claude (anthropics/knowledge-work-plugins on GitHub) lists two common errors. Each one points back to an item on the example's list of requirements: an app of type General App (OAuth), a redirect URL equal to the app's callback URL, and scopes (permissions), typically `chat_message:write` and `chat_channel:read`.

**If the error is `Invalid redirect`**

The example attributes this to a mismatch between the redirect URL used in the code exchange and the one in the Zoom Marketplace configuration. The code exchange is the server-side request that trades the authorization `code` for tokens:

```js
// POST https://zoom.us/oauth/token
// grant_type=authorization_code&code=...&redirect_uri=...
// Authorization: Basic base64(client_id:client_secret)
```

This POST sends `grant_type=authorization_code`, the `code` and a `redirect_uri`, and it authenticates with a Basic header made from `client_id:client_secret` in base64. Compare the `redirect_uri` value in this request with the redirect URL configured in the Marketplace, and make the two match.

**If the error is `Invalid access token, does not contain scopes`**

Two causes are given. The app may be missing scopes, so check its scope list against what it needs, starting with the two typical Team Chat scopes above. Alternatively, the scopes were changed and the user did not re-consent afterward. In that second case the app's configuration can already be correct, and the remaining step is for the user to consent again.